**Handling canceled and expired requests in a Rust batch reader**

Success and error are not the only outcomes for a request in Claude's Message Batches API: it can also be canceled or expired. Rust code using the Anthropic SDK covers those two cases with a final catch-all arm and logs them through `other.kind()`. The arms before it match `Succeeded` and `Errored`, both variants of the enum that types each line's `result`, `MessageBatchResult`.

```rust
let id = line.custom_id;
match line.result {
    MessageBatchResult::Succeeded(_) => println!("[{id}] succeeded"),
    MessageBatchResult::Errored(_) => eprintln!("[{id}] errored"),
    other => eprintln!("[{id}] {}", other.kind()),
}
```